**Q: Our template has a bunch of cells with names attached instead of plain addresses. Does Anthropic's 3-statement-model skill say how Claude should treat those?**

A: It does. Those are named ranges, and the 3-statement-model skill in the anthropics/financial-services GitHub repository notes that templates often use them for key inputs and outputs. Before entering data, Claude is told to review the existing named ranges, which Excel lists under Formulas → Name Manager. The common ones, according to the skill, are revenue growth rates, cost percentages, the scenario selector cell, and key outputs such as Net Income, EBITDA, Total Debt and Cash. After that review, Claude is to make sure that inputs are entered in the cells that feed into these named ranges.